**Q: First time wiring third-party services into Claude Managed Agents. I declared GitHub and Slack MCP servers on the agent. Where does their auth go, and can I print it afterwards to double-check?**

Auth goes in a vault, which is the store for credentials that sessions use. Reuse a vault you already have, or create one with `vaults.create()`. Then call `vaults.credentials.create()` once for each MCP server the agent declares. In your case that means two credentials, one for GitHub and one for Slack.

Printing them back won't work, as vault credentials are write-only: you can put a value in, but you can't read it out. To confirm a credential is right, exercise it with a smoke-test session that calls the server.